Mei's hookify rule matches correctly, but its whole message is the word "Don't." A teammate asks what that text is for and how it could be better.

In a hookify rule, the markdown after the frontmatter is the message shown to Claude when the rule triggers. The writing-hookify-rules skill from Anthropic's claude-plugins-official repository says a good message explains what was detected, explains why it is problematic, suggests alternatives or best practices, and uses formatting such as bold and lists for clarity. Its example reads:

```markdown
⚠️ **Console.log detected!**

You're adding console.log to production code.

**Why this matters:**
- Debug logs shouldn't ship to production
- Console.log can expose sensitive data
- Impacts browser performance

**Alternatives:**
- Use a proper logging library
- Remove before committing
- Use conditional debug builds
```

Mei can rewrite her message along those lines.